A product owner at a publishing house maintains a style-checking plugin and wonders whether it serves the developers in Claude Code or the editors in Cowork. Hallway conversations give conflicting answers.

Every row from the Claude API's Get Plugin Usage endpoint (`GET /v1/organizations/analytics/plugins`, which requires the `read:analytics` scope) carries one metrics object for each of these two surfaces. `claude_code_metrics.distinct_session_plugin_used_count` tells him in how many different Claude Code sessions the plugin was invoked. `cowork_metrics.distinct_session_plugin_used_count` does the same for Cowork sessions. The unit is the session, so comparing the two shows where the plugin is used. Either value is null on aggregated rows where a distinct count cannot be computed. His dashboard should display such a null as unavailable rather than plotting it as zero sessions.